# Troubleshooting: nothing new in the bucket after EFS test requests

**Situation.** Your platform offers Enterprise Frontier Safeguards (EFS), your first customer is approved, and you are verifying the setup before sending real requests. You sent tests, but the bucket shows no new objects.

**Is this the right check for you?** Watching for new objects applies when your platform holds the bucket. Two cases need a different procedure:

- Another workspace already sends data to your bucket. Follow "Check your setup" in the EFS setup guide.
- The customer holds their own bucket. Use the check for a linked workspace.

**Were the tests sent as intended?** Each test request should include the customer's user profile ID in the `anthropic-user-profile-id` header, the same header that every real request for that customer will carry. The tests should also go through the workspace with EFS on. If you resend them, keep the content harmless, because Anthropic attributes these requests to the customer whose ID they bear.

**Did you look in both locations?** The setup works when new objects appear under either of these prefixes:

```text
slab/
safeguards-data/slab/
```

**Still empty?** Follow the checks for your bucket type. There is one set for an Amazon S3 bucket and another for a Cloud Storage bucket.

**After the first object arrives.** Don't switch on real traffic immediately. Wait 10 minutes, counted from the first new object, and then begin.